**I've inherited a huge legacy system and honestly don't know where to start cleaning it up. Does Claude Code help with figuring that out?**

Anthropic says it does, and calls this use "legacy system analysis" on its code modernization page. Teams use Claude Code for three tasks here, according to Anthropic. They generate dependency graphs, which show how parts of the code rely on each other. They identify dead code, the code that is no longer used. They also prioritize refactoring, and Anthropic names two bases for that ranking: code complexity metrics and business impact. The prioritization task is the one that speaks most directly to where a cleanup should begin.